# Worked example: tracing typed replies through an `AskUserQuestion` handler

Suppose a terminal program uses the Claude Agent SDK for TypeScript. It imports `query` and the `PermissionResult` type from `@anthropic-ai/claude-agent-sdk` and reads keystrokes with `readline/promises`. Claude calls `AskUserQuestion`, its tool for clarifying questions, which allows 1-4 questions per call and 2-4 options per question. This call holds one question, "Which sections should I include?", with `multiSelect` set and three options labeled Introduction, Methods and Conclusion.

The handler prints the `header` and `question`, numbers each option's `label` and `description`, and, because of `multiSelect`, shows "(Enter numbers separated by commas, or type your own answer)". The reply goes through this parser:

```typescript
function parseResponse(response: string, options: any[]): string {
  const indices = response.split(",").map((s) => parseInt(s.trim()) - 1);
  const labels = indices
    .filter((i) => !isNaN(i) && i >= 0 && i < options.length)
    .map((i) => options[i].label);
  return labels.length > 0 ? labels.join(", ") : response;
}
```

| User types | Stored answer | Reason |
| - | - | - |
| `2` | `Methods` | One valid number |
| `1, 3` | `Introduction, Conclusion` | Labels joined with `", "` |
| `1, 9` | `Introduction` | 9 is out of range and is filtered out |
| `9` | `9` | No valid number, so raw text is kept |
| `i don't know` | `i don't know` | Free text |

The value is saved with `answers[q.question] = parseResponse(response, options)`, where `answers` is a `Record<string, string>` keyed by question text. After the handler returns, Claude continues the task. Inside the `for await (const message of query(...))` loop, one line prints the final output:

```typescript
if ("result" in message) console.log(message.result);
```